An account manager has an advertiser on the phone asking why a campaign was rejected. All she has is a paragraph a model wrote, with no rule name and no value to point at.

The rule engine in the Claude Cookbook guide "Content policy enforcement with Claude" records every assertion, each single field test, in a trace that keeps its `all`/`any`/`not` structure. In Python, `evaluate(rules, fields, context).explain()` renders it. The guide's synthetic demo, a bonus of 1500 with context `{"state": "NJ"}`, prints:

```
DECISION: BLOCK
  ✗ [flag] bonus_cap_flag
      T  bonus_amount_usd gt 1000  (actual: 1500)
  ✗ [block] nj_bonus_cap_block
      scope:
        T  state eq 'NJ'  (actual: 'NJ')
      T  bonus_amount_usd gt 1000  (actual: 1500)
```

The output gives the decision and each assertion with its actual value. It also lists rules that did not apply, as `– out of scope: nj_bonus_cap_block`, and names undetermined fields, as `could not determine: bonus_amount_usd`.